The head of litigation at a manufacturer has a free quarter-hour. Her department already rates risk in its own way and has set rules on who approves settlements, and she wants drafts and triage to reflect them.

Full setup is the option for her. In the litigation-legal plugin from Anthropic's claude-for-legal repository, the `/cold-start-interview` skill offers a quick setup of about 2 minutes and a full one of about 15 minutes. The quick version relies on working defaults. The full version adds:

- her real severity × likelihood bands
- the settlement-authority ladder (for in-house users) or fee economics (for solo practitioners)
- the outside-counsel roster
- house brief style, drawn from a seed brief, meaning an exemplar she supplies
- privilege-log format
- demand-letter templates
- landscape notes

As an in-house user, she would be asked about the settlement-authority ladder rather than fee economics.